# Design note: laying out issuers, rules and workspaces for Claude API federation

**Context.** Our services run on a production EKS cluster, a staging cluster, and GitHub Actions. All will reach the Claude API through Workload Identity Federation, which exchanges a JWT signed by an identity provider for a short-lived Anthropic access token that acts as a service account.

**Issuers.** A federation issuer registers one OIDC provider with our Anthropic organization. We follow the typical layout of one per environment, which gives us three.

**Rules.** A federation rule maps matching JWTs from an issuer to a service account. An issuer may have many rules, divided by team, namespace, or permission level, and we will divide ours by team. Each deployment must carry its own rule ID (`fdrl_...`), because the client names the rule in its exchange request. Anthropic verifies the JWT against that rule's criteria and performs no search across other rules.

**Workspaces.** Every federated token is limited to one workspace. Most of our rules will be enabled for a single workspace, which then becomes the token's scope. The shared CI rule will be enabled for two workspaces, so its requests must set `workspace_id` to one of them or the exchange will fail. Enabling a rule for all workspaces brings the same requirement.

**Membership.** Service accounts start as members of the default workspace only. Our provisioning checklist therefore adds each account to any other workspace where it has to act. The step is equally necessary for service account keys scoped to the organization.

**Lifetimes.** Each rule controls how long its minted tokens last through `token_lifetime_seconds`. The permitted span runs from 60 seconds (one minute) to 86,400 (one day). Cluster rules stay at the default of 3,600, and the CI rule uses 600.